The `openshell-policy` quickstart in anthropics/claude-quickstarts suits teams that run several kinds of Claude Managed Agents on sandboxes they host, where the person who decides the limits is not the one who operates the agents, and where it must be shown afterwards that the limits held. Its README lists three cases for looking elsewhere: one static `policy.yaml` covers the agents (the `../openshell` quickstart does that), sandboxes run on more than one host, or the risk is in MCP servers or web tools, which never pass through a sandbox.